**`ccr_agent_proxy_anthropic_oidc_token_minted`**

`ccr_agent_proxy_anthropic_oidc_token_minted` is an activity type in Anthropic's Compliance API (`GET /v1/compliance/activities`). It records that the Claude Code agent proxy, which injects credentials into requests Claude Code sessions send to approved external services, minted a short-lived identity token for an anthropic_oidc credential. An event is recorded per fresh token issuance. A request served from the proxy's short-lived token cache does not mint a new token, so it is not recorded here. Per-request detail for traffic the credential was injected into is available in the agent proxy network events.